# Design note: trialing HTTP alongside an existing stdio MCP server

**Context.** Our room booking server, written with the MCP Python SDK, is registered in Claude Code as `rooms`. It calls `mcp.run()` with no transport named, so it uses stdio (standard input and output): Claude Code starts it on each developer's computer for every session, and it serves that developer only. We want to try HTTP before hosting it.

**What changes.** MCP uses the word *transport* for how an app and a server exchange messages, and its two main transports are stdio and Streamable HTTP. A local trial touches only the line that starts the server:

```python
if __name__ == "__main__":
    mcp.run(transport="streamable-http")
```

**Consequence for workflow.** Claude Code no longer launches the server. The developer starts it and keeps it running:

```bash
python path/to/server.py
```

Seeing `Uvicorn running on http://127.0.0.1:8000` in the terminal means it is ready. That terminal stays busy, so Claude Code commands go in a second one.

**Registration.** Claude Code has to be told both the transport and the URL:

```bash
claude mcp add --transport http rooms-http \
  http://localhost:8000/mcp
```

Here `--transport http` marks the server as Streamable HTTP. The URL is the address from the startup line plus the SDK's default path, `/mcp`.

**Naming decision.** The name in `claude mcp add` is up to the developer. We chose `rooms-http` so that it differs from `rooms`, the stdio version we already use.

**Out of scope.** The trial gives nobody else access, because only programs on the developer's computer can reach the localhost URL.